**Cleanup review versus bug-hunting review in Claude Code**

Hunting for bugs and tidying code became separate commands in Claude Code on May 28, 2026. The full review that looks for bugs was `/code-review --fix`. A review limited to cleanup, covering efficiency, altitude, reuse, and simplification with the fixes applied, was what version 2.1.154 assigned to the command that had previously run the full review, `/simplify`.

```text
/code-review --fix
/simplify
```